**Collecting the result of a Confluence content conversion**

A loop that waits for a Confluence Cloud body-format conversion should have a limit and should quit when the status is `FAILED`, says the confluence plugin's API reference in Anthropic's claude-tag-plugins repository; `error` then explains what went wrong. `WORKING`, `QUEUED` and `RERUNNING` are the other statuses seen apart from `COMPLETED`, which is when `value` holds the converted body. The cache keeps results for roughly 5 minutes. The call being repeated is the v1 `GET /rest/api/contentbody/convert/async/{id}`.